Pixel coordinates break when a window is resized, which is a weakness of coordinate-based browser automation according to the README of Anthropic's Browser Automation Demo with Claude. The more reliable alternative, in that README's account, is to target elements, because doing so keeps working across different screen sizes and layouts. In the demo's custom browser tool, found in `browser-use-demo` within `claude-quickstarts`, element-based targeting is done through the parameter named `ref`.